**Where to find payload IDs for the `contactcenter` and `phone` RTMS events**

For two of the products that support Zoom RTMS, the payload ID has to be looked up in Zoom's own documentation, because the Zoom plugin's RTMS webhooks reference in anthropics/knowledge-work-plugins defers to it. The reference does give their event patterns and app types. Events matching `phone.rtms_*`, handled with a General App, belong to Zoom Phone. Events matching `contactcenter.rtms_*`, handled with a Contact Center App, belong to Zoom Contact Center.